Can an agent reach an internal tool server without HTTPS because it sits on your own network? In self-hosted Claude Managed Agents it can't, unless the host is a loopback address. A private hostname such as `mcp.internal.example.com` falls under the same rule as a public one. HTTPS is required in the Model Context Protocol (MCP) server URL that you give the agent with the MCP connector.